**Q: I'm new to Anthropic's Data Analyst plugin and like to know what a tool will do before I run it. When I use /create-viz, what process is Claude supposed to follow?**

A: The create-viz skill lays out six steps. First, understand the request by working out the data source, the chart type, the purpose (exploration, presentation, report or dashboard component) and the audience (technical team, executives or external stakeholders). Second, get the data. Third, select a chart type. Fourth, generate the visualization by writing Python code. Fifth, apply design best practices covering color, typography, layout and accuracy. Sixth, save the chart and present it, along with the code that produced it and suggested variations.